The `deployments` table in a restored self-hosted Claude Managed Agents database drives scheduled deployments on the backup's schedules, ignoring later archives, pauses, or edits. For backups taken on 0.20.0 or later, pause all of them before a server starts:

```sql
UPDATE deployments SET paused = TRUE, next_run_at = NULL
  WHERE archived_at IS NULL AND NOT paused RETURNING id;
```

On Kubernetes, run it on `<database>` as `<role>`. On Docker Compose, send it through `psql` in the `postgres` container from the old Compose directory. Keep the output, because it lists the IDs you paused.